**Q: Since the science differentiation skill allows up to two scaffolds on a task, I assume it always uses both. Correct?**

Not quite. In Anthropic's `k12-lesson-differentiation` skill, the science reference caps embedded scaffolds (supports printed on each task, like an organizer or hint text) at 1–2 per task, and the second one has to earn its place. Claude is told to pick a primary scaffold first. A second is added only if it contributes a genuinely different mode. When the second scaffold covers the same cognitive ground as the first, the instruction is to drop it, which leaves the task with a single embedded scaffold.